A USB-C port is a useful picture for one open protocol in AI development: a single, unified way of plugging AI models into a range of tools and data sources. AI systems that use it reach external resources by a standard method and keep their context consistent between interactions. The protocol, which standardizes how applications give context to large language models and is also used with the Claude API, is the Model Context Protocol (MCP).